`$.model.stream` gives a mod (plugin code that extends Claude Code) a model completion read piece by piece as it is written. It arrived in Claude Code 2.1.333. The same release added `schema`, for JSON replies, and `thinking`, for extended thinking, to `$.model.complete`, and the results now name the model that answered.

```
$.model.stream
$.model.complete
schema
thinking
```